# Help Desk Reply: "I Set `workspace_id`, So Why Does Terraform Stop?"

Thanks for sending your provider block. You are using the beta Anthropic Terraform provider against the Claude API, and you added `workspace_id` to move your resources into a staging workspace. The provider stopped because that argument is not a selector. Your credential determines the workspace, `workspace_id` is optional, and the provider halts when the two disagree. Either switch to a credential for the staging workspace or correct the ID.

One exception exists, starting with provider 0.2.0. An API key with no workspace scope acts in whichever workspace `workspace_id` names. Admin API keys are excluded from that exception.

You also asked how to stop hard-coding the organization. On the Claude API `organization_id` is mandatory, and nothing but the provider block sets it, so route it through a variable:

```hcl
variable "organization_id" {
  type = string
}

provider "anthropic" {
  organization_id = var.organization_id
}
```

Supply the value with the environment variable `TF_VAR_organization_id`. It is a UUID, which you can copy from the Organization settings page in the Claude Console or from the output of `ant auth status` in the Anthropic CLI once you have logged in.

About your planned second stack on a cloud platform: don't reuse this block there. With `platform = "aws"` (Claude Platform on AWS) or `platform = "google_cloud"` (Claude Models on Google Cloud, Anthropic managed), the provider rejects `organization_id` and `profile`. It authenticates with that cloud's credentials rather than Claude API ones, and it offers fewer resources.